**Video, screen share and audio compared in the Zoom Video SDK for Windows**

Three kinds of media in the Zoom Video SDK for Windows use different objects and different callbacks on `IZoomVideoSDKDelegate`, the interface an app subclasses to receive events. The comparison follows the "SDK Architecture Pattern" guide in the partner-built Zoom plugin (anthropics/knowledge-work-plugins).

| | A user's video | A remote screen share | Audio |
|---|---|---|---|
| Object used | `IZoomVideoSDKCanvas` | `IZoomVideoSDKShareAction` | `IZoomVideoSDKAudioHelper` |
| How it is obtained | `user->GetVideoCanvas()` | Passed into the callback | `sdk->getAudioHelper()` |
| Callback | `onUserVideoStatusChanged` | `onUserShareStatusChanged` | `onUserAudioStatusChanged` |

Video is reached through a user. `sdk->getSessionInfo()` returns the `IZoomVideoSDKSession` (Level 2 of the SDK's singleton tree), and from it `getMyself()` returns the local `IZoomVideoSDKUser` while `getRemoteUsers()` returns an `IVideoSDKVector<IZoomVideoSDKUser*>*` (Level 3). Each user has two Level 4 objects: the canvas, and an `IZoomVideoSDKRawDataPipe` from `GetVideoPipe()`. Subscription uses both, and it belongs in `onUserVideoStatusChanged`, when video is ready, not in `onUserJoin`:

```cpp
for (int i = 0; i < userList->GetCount(); i++) {
    IZoomVideoSDKUser* user = userList->GetItem(i);
    if (user->GetVideoPipe()->getVideoStatus().isOn) {
        user->GetVideoCanvas()->subscribeWithView(hwnd, aspect, resolution);
    }
}
```

Screen share differs in that the app subscribes through the share action it receives in `onUserShareStatusChanged`. The guide's call passes two arguments: `shareAction->subscribeWithView(shareHwnd, ZoomVideoSDKVideoAspect_Original)`.

Audio is controlled with direct method calls on its helper: `startAudio()`, `muteAudio(user)` and `unmuteAudio(user)`. Changes in audio status come back through `onUserAudioStatusChanged`.